**Which organization a plugin read targets in two special cases**

Each plugin read in Claude Enterprise targets one organization. Some Compliance Access Keys are confined to a single organization, and their Plugins API (Admin API) reads stay limited to it. Other keys have no organization of their own, so the caller has to say which linked organization to read on each call. For those keys, the query parameter that names the target is always required, and it is called `organization_id`.